**Am I right that `SKILL.md` is the only file a skill for a Claude Code plugin really must have?**

Yes. The skill-development skill in Anthropic's plugin-dev toolkit describes every skill as a directory with one required file, `SKILL.md`. That file needs YAML frontmatter with two required fields, `name` and `description`, plus Markdown instructions. Bundled resources are optional and go in three subdirectories:

```
skill-name/
├── SKILL.md (required)
├── scripts/
├── references/
└── assets/
```

The `scripts/` folder holds executable code, `references/` holds documentation intended to be loaded into context as needed, and `assets/` holds files used in output, such as templates, icons and fonts.